While drafting a cost sheet for a freight invoice reader, a developer adds a row for a per-document surcharge, assuming that reading uploaded invoices must be billed separately from ordinary chat.

That row can be deleted. PDFs sent to Claude through the Messages API are charged at standard API pricing, and there are no additional PDF fees. What the invoice costs is a matter of the tokens it consumes. Those come from two places, because each page is delivered to the model as extracted text plus an image of the page. Text typically takes 1,500–3,000 tokens per page depending on density, and a page image takes at most 1,568 visual tokens on every model. The cost sheet therefore needs token estimates priced at standard API rates. Token counting can estimate them for sample invoices, and each response reports consumption in its `usage` field.